**Sorry if this is basic, but which kinds of products does Claude Platform treat as promptable? I keep picturing chatbots and nothing else.**

The range is wider than chatbots. "Promptable" is one of two classifications for an offering on Claude Platform, the other being "non-promptable", and the deciding factor is what end customers can do with the product. Six typical offerings are promptable:

1. Coding assistant
2. General-purpose assistant
3. Model gateway or resold API access
4. Agent or app builder
5. Open-ended drafting tool
6. Video generator

In these products, end customers describe what they want, ask anything, send their own prompts, or write their own instructions. The six are typical versions, so a product that behaves differently is classified on its own behavior.